**Q: I'm new to managing Claude for our lab and honestly a bit lost in the menus. How do I find out how many Claude Science sessions we've had?**

Open Analytics from the user menu, then select the Claude Science tab. That tab shows adoption and session metrics for Claude Science.

If you are already in settings, there is a shortcut: go to Organization settings > Claude Science and select the Monitor usage link, which opens Analytics too.

When reading the numbers, keep in mind that use of the Claude Science plugin in Claude adds to active members, sessions and skills, while other counts, such as messages, cover only the standalone Claude Science desktop app, which has closed.